A contractor builds a support assistant for a bicycle retailer. He takes a request to Claude that already works and adds the field for continuing a stored conversation. Now the request is refused.

The field he added is `thread`, which uses Threads in the Claude Messages API. Threads do not support every request field or every organization setting. A request that combines `thread` with an unsupported one gets HTTP 400 and the error code `thread_unsupported_request`.

He first looks for `unsupported` in the error. When it is present, it names the request field or organization setting that caused the refusal, but it is not always there. He then has two options: send the full conversation without `thread`, or change the field that Threads do not support.